**What happens after a card is removed from Claude billing**

Priya and her former business partner shared a credit card that was saved on her Claude Ultra subscription, purchased on the web. They have split the company, and she wants to know that the shared card will not be billed next month.

Removing the card settles this. A card removed from Settings > Billing on a web-purchased Claude Pro, Max, or Ultra plan is not used for future renewals or for auto-reload unless it is added back.

Priya first makes her own card the default, because the default payment method cannot be removed. She then opens the three-dot menu (More actions) beside the shared card and chooses "Remove". Removal is blocked while the subscription or an unpaid invoice still uses that card. Changing the default alone would leave the shared card saved.